**Q: While rehearsing, I keep noticing holes in my deck's argument. My habit is to open a browser, draft the missing text there, then build and format a slide by hand. Is there a shorter route?**

With Claude for PowerPoint, you describe what is missing in the chat inside PowerPoint and Claude fills it in. This is a common workflow, and it replaces both parts of your routine: switching to a browser to draft text and manually formatting a new slide. Suppose your fintech assessment mentions AI multiple times but never pulls the thread together. You would tell Claude to add a new slide that brings those ideas together, and it builds that slide in the deck.